**If I ask the lead-triage skill for a follow-up email, it shows me a draft and doesn't send anything, correct?**

Correct, as the happy-path example of the lead-triage skill in Anthropic's Small Business plugin presents it. The follow-up to the sample lead Sarah Chen is marked "Draft shown. Not sent." It also leaves two bracketed placeholders, one for availability that the owner adds after booking and one for the owner's name:

```
Subject: Re: API limits question

Hi Sarah,

Happy to answer the API limits question properly on a short call rather
than over email.

[Owner adds availability after booking]

Would that work?

[Owner name]
```

The plugin's README states the same principle for all its skills: "nothing sends, posts, or gets paid without your say-so."